When the content of an artifact version has to be retrieved for compliance purposes, the Claude API offers a dedicated route within its Compliance API. That route takes an artifact version ID, such as `claude_artifact_version_abc123`, and gives back the text the version holds. It is called Download artifact content, and the request that invokes it is `GET /v1/compliance/apps/artifacts/{artifact_version_id}/content`.